Hana runs IT for a university research lab. One of the lab's Slack channels set up for Claude Tag runs Claude's sessions in an environment she never configured on that channel, and she thinks a parent channel is supplying it. She needs to know which one.

In the Anthropic Terraform provider (public beta), the `anthropic_beta_claude_tag_slack_channel` resource records this in its read-only `sources` attribute, which gives the settings level each setting comes from. One of those levels is `slack_parent_channel`. It has a read-only String attribute named `slack_channel_id`, and at this level the value is the parent channel's identifier, starting with `slch_`.

```
sources.environment_id.slack_parent_channel.slack_channel_id
sources.enabled.slack_parent_channel.slack_channel_id
```

For the environment question, Hana reads the first path. The attribute name matches the one under `slack_channel`, so the level name is what tells her the identifier belongs to the parent rather than to the channel itself.